**Android-MCP speed: what's the delay between one action and the next?**

Expect roughly 2 to 4 seconds. The Claude marketplace listing for Android-MCP, an MCP server that lets AI agents operate Android devices, names "Real-Time Interaction" as a key feature and says that typical latency between actions ranges "2-4s". Latency here means the wait between one action on the device and the following one. The figure is the listing's own claim, and it is given as a typical range rather than as a fixed value. It refers to the gap between actions, not to the time needed for a whole task such as navigating through an app.